The Board & Secretary module of Anthropic's Corporate Counsel Plugin contains two skills. The board-minutes skill turns meetings detected on the calendar into draft minutes in house format. The written-consent skill drafts precedent-matched unanimous written consents by searching a consents repository for precedent; it includes a signatory tracker and gives a scope warning for major one-off actions. It is run with:

```
/corporate-legal:written-consent
```